**Q: I was browsing the Claude marketplace and assumed the Notion Memory plugin does just one thing, memory. Is that all I'd be getting?**

No, it contains more than that. The Notion Memory plugin includes five items. One is its own notion-memory skill, and the plugin's headline purpose is long-term memory for Claude across sessions via Notion. The other four are bundled in, and the plugin's listing calls them "the 4 official Anthropic Notion skills": knowledge-capture, meeting-intelligence, research-documentation and spec-to-implementation. In the list of included items they carry a prefix, appearing as notion-knowledge-capture, notion-meeting-intelligence, notion-research-documentation and notion-spec-to-implementation.